# Decision guide: direct or third-party connection for Claude for Outlook

Claude for Outlook, the add-in for the Outlook inbox and calendar, connects in one of two ways. A user can sign in with a Claude account on a Pro, Max, Team, or Enterprise plan and connect directly to Anthropic. An organization can instead route the add-in through a third-party platform, where no Claude account is needed: Amazon Bedrock, Vertex AI, Microsoft Foundry, or an LLM gateway.

| Question | Direct to Anthropic | Third-party platform |
|---|---|---|
| Which models are available? | Those in the model menu, which depend on the plan and the organization's settings | Claude Opus 4.7 and later, and Claude Sonnet 5 and later |

**If the team depends on an earlier model generation,** a third-party platform rules it out, because generations before those are not available in Outlook there.

**If the team needs the Microsoft 365 connector that Anthropic hosts,** the third-party route does not fit. That connector isn't supported on a third-party platform.

**If admins want approval for every connector use,** the direct connection offers a control. A connector's approval card can carry an "Always allow" button that stops further prompts. Admins of the Claude organization can remove the button for all connectors, for a single connector, or for some of a connector's tools. Users then see "Your organization requires approval each time this tool is used." Claude asks each time, even where the user chose "Always allow" for that connector earlier.

Certain actions lack the button without any admin decision. Sending mail or Teams messages through the Microsoft 365 connector always needs the user's approval, and the card reads "This tool requires your approval each time it is used."